Beyang Liu, Chief Technology Officer and Cofounder of Sourcegraph, said the company decided to use Claude as the default chat model in Cody, its AI coding assistant. He called Claude "fantastic at incorporating the context we provide into accurate answers about a user's private codebase and writing code that fits within the context of your code." Liu added that the Claude 3 family, from Opus to Haiku, provided several points along the frontier of speed and intelligence that powered multiple Cody features.